A developer building an invoice-sorting assistant wants to watch an agent work end to end on her own workstation, with its tool calls running on that machine. She has been sketching a home-made setup: a database for state, a job runner, and a script that starts a fresh container for every conversation.

Self-hosted Claude Managed Agents covers that ground, and it can be started on one machine with Docker Compose. The Compose stack has three parts: the server, the server's PostgreSQL database, and a set of workers. The workers run each session in a sandbox container of its own, so two sessions of her assistant get two containers. Once the stack is up, she can chat with an agent from her terminal and confirm that its tool calls ran in a sandbox container. The Compose stack is for development, not for production.